`FileID` identifies one file that Claude wrote while using code execution through the Anthropic Go SDK. These IDs sit in the nested `b.Content.Content` field of a `BashCodeExecutionToolResultBlock`, one entry for each file. Since the outer `b.Content` is a union, confirm `b.Content.Type` before iterating. Each collected ID can later be passed to `client.Files.Download` to fetch the file's bytes.

```go
var fileIDs []string
if b.Content.Type == "bash_code_execution_result" {
    for _, output := range b.Content.Content {
        fileIDs = append(fileIDs, output.FileID)
    }
}
```